Installing a Claude Code plugin by bare name, with no `@marketplace` after it, fails when no registered marketplace (plugin catalog) lists that name. The wording of the error shows which command you ran. From the shell, `claude plugin install <name>` reports `Plugin "<name>" not found in any configured marketplace`. Inside a session, `/plugin install <name>` drops the word "configured" and gives `Plugin "<name>" not found in any marketplace`.